Surfacing brand-owned content in Google Drive can be done by searching on the file's owner, namely members of the marketing team. Living brand documents commonly take the form of Google Docs or Google Slides, and Slides presentations may hold brand overview decks. Team-wide shared drives are a frequent home for brand materials, while the newest version of a document is found among recently modified files. These tips form part of the discover-brand skill's search strategies in Brand Voice, a Tribe AI plugin for Claude Cowork.